**Our requests declare `code_execution_20250522`. I assumed tool versions carry over between models, so I can leave it alone for Claude Haiku 5.5?**

That one has to change. The versions of the code execution tool that Claude Haiku 5.5 accepts are `code_execution_20250825` and later. The version you have, `code_execution_20250522`, is the Python-only one and predates that range. When you migrate Messages API code to `claude-haiku-5-5`, for example from Claude Haiku 3.5 or Claude Haiku 3, move to `code_execution_20250825` or a newer version of the tool.